**A thread begun on an older model continues on Claude Sonnet 5.6**

A support thread that started on Claude Sonnet 4.6 is loaded from storage and continued on Claude Sonnet 5.6 through the Messages API. Two migration steps apply. Because the thread was stored, it goes through the same account that produced it, which is a step for all starting models other than Claude Sonnet 5.5 and Claude Haiku 5.5. Because the model changed partway, the request includes every earlier turn, the universal step known as sending the full history.